In the `ant` CLI for the Claude API, `ant auth print-credentials --access-token` takes the token's expiry into account before producing output. If the active profile's access token has expired, or is near expiry, the command refreshes the token first and prints it afterward. A `curl` request that runs the command inline therefore gets the refreshed token in those cases:

```bash
-H "Authorization: Bearer $(ant auth print-credentials --access-token)"
```